The `api_key` argument of `anthropic.Anthropic` in the Anthropic Python SDK passes a key to the client explicitly. It is meant only for cases where a specific key must be injected. In other situations, such as local development with Claude Managed Agents, the argument is left out and the client resolves credentials from the environment.

```python
import anthropic

client = anthropic.Anthropic(api_key="your-api-key")
```